**Member removal and account disabling: two ways to lock someone out of Claude Enterprise**

Removing a member keeps them out of a Claude Enterprise organization. Disabling their account in the identity provider does too, provided that the organization requires single sign-on. Disabling alone might not end sessions that are already open, so follow this order:

1. Sign the person out of the identity provider.
2. Sign them out of Claude, for example with the Admin API's beta sign-out-everywhere request.
3. Remove them, or disable their identity provider account.